How much of running a department's common area in Zoom Team Chat can be scripted? Oluwaseun, an IT lead at a university, asks this before deciding whether to assign a developer to the job.

The relevant group in the Zoom Team Chat API is the Shared Spaces tag. According to the Team Chat reference in the partner-built Zoom plugin for Claude (repository anthropics/knowledge-work-plugins), the tag has 13 operations, all under `/chat/spaces`. Five handle the shared spaces themselves: list, create, get, update settings and delete. The remaining eight sit below `/chat/spaces/{spaceId}`, with two on `/admins`, two on `/channels`, three on `/members` and one on `/owner`.

The reference is meant for endpoint discovery and inventory. For exact scopes, it directs developers to each operation's page on the Zoom API Hub before implementation.